The `Server` constructor of the MCP TypeScript SDK defines a two-way Claude Code channel, an MCP server that pushes events into a session and lets Claude reply. It takes a name and version, the `claude/channel` capability, a `tools: {}` entry for tool discovery, and `instructions` for Claude:

```ts
const mcp = new Server(
  { name: 'webhook', version: '0.0.1' },
  {
    capabilities: {
      experimental: { 'claude/channel': {} },
      tools: {},
    },
    instructions: 'Messages arrive as <channel source="webhook" chat_id="...">. Reply with the reply tool, passing the chat_id from the tag.',
  },
)
// register tool handlers here
await mcp.connect(new StdioServerTransport())
```

The tool handlers are registered after construction and before the connection. Channels are in research preview; Team and Enterprise organizations must enable them explicitly.